**Terraform proposes to create something that already existed**

A plan that warns an object is gone and offers to create it again tells you that someone deleted or archived it outside Terraform. That is the usual response from the Anthropic Terraform provider. It differs for three kinds of object, namely service accounts, workspace service accounts, and federation resources. For those, planning with a federation profile or a login produces an error if the credential doesn't have the `org:admin` scope.